Each Anthropic tool for the Claude API has its own latest version number. The `ant` CLI is at `2.24.0`. The Python and Ruby SDKs are both at `2.25.0`, and the TypeScript and PHP SDKs are both at `1.25.0`. The C# SDK is at `13.25.0`, the Go SDK at `2.27.0`, and the Java SDK at `3.27.0`. The Rust SDK, which is in beta, is at `0.5.0`. These numbers are also published as JSON at `https://platform.claude.com/docs/sdk-versions.json`.